**Briefing: the cache read price cut on Claude Sonnet 5.5**

Anthropic halved the price of prompt cache reads on Claude Sonnet 5.5. The rate was $0.20 per million tokens and is now $0.10 per million tokens. The change was announced in the claude.com changelog under the headline "Cache reads on Claude Sonnet 5.5 now cost half as much".

**What a cache read is.** Tokens are the units of text that a model processes and that usage is priced in. A cache read occurs when tokens of a prompt are read from the prompt cache, which holds prompt content for reuse.

**Which model the price covers.** The $0.10 rate belongs to Claude Sonnet 5.5. Cache read prices differ from model to model, so neither the new figure nor the old $0.20 figure should be assumed for any other Claude model.

**The expected effect.** According to Anthropic, the cut makes Claude Sonnet 5.5 run around 20% cheaper on most agentic work, meaning work that the model carries out as an agent over a series of turns. The company's reasoning is that long agent conversations read from the cache on every turn, so the lower rate applies again and again throughout such a conversation.

**How to read the 20% figure.** It is Anthropic's approximation, and it is stated for most agentic work, not all of it. It is also a different number from the price cut itself: the cache read rate fell by 50%, while the roughly 20% describes the overall cost of running Claude Sonnet 5.5 on that kind of work.